**When an agent's shell commands fail in a process-limited container**

Shell commands from a Claude Code or Agent SDK agent can begin failing inside a Docker container when zombie processes pile up and exhaust the process limit. The option that reaps those zombies is `--init`. The limit itself exists to stop fork bombs, and in the hardened example it is set on processes and threads with `--pids-limit 600`. A related safeguard against resource exhaustion restricts memory use, and its flag is `--memory 2g`.

```bash
docker run --init --pids-limit 600 --memory 2g agent-image
```